"AI Fluency: Framework and foundations," a course on Claude Academy, is released under the CC BY-NC-SA 4.0 license. Its copyright notice is dated 2025 and names Rick Dakan, Joseph Feller, and Anthropic. The work was supported in part by the Higher Education Authority, Ireland, through the National Forum for the Enhancement of Teaching and Learning.